Sam, who configures Claude Code for a teaching lab, is trimming the tool list down to a handful by adding deny rules that name whole tools. Every tool he names disappears from Claude's context except one: `EndConversation` stays.

A deny rule with a bare tool name, such as `Bash`, normally removes that tool so Claude never sees it, and this works for every tool apart from `EndConversation`. A deny rule cannot remove `EndConversation` while any other tool remains available. Ask rules, which usually prompt for confirmation when Claude tries to use a tool, never prompt for it either. As long as Sam leaves other tools in place for the students, he should expect `EndConversation` to remain regardless of the deny or ask rule he writes for it.